**I'm writing a Node health check in TypeScript, and a teammate wants the same data over plain HTTP. How do we both pull a scheduled deployment's errors?**

Both of you query the deployment run records of Claude Managed Agents (beta), filtered with `has_error`. In the TypeScript SDK the resource is camelCase, `deploymentRuns`, while the parameters stay snake_case:

```typescript
for await (const run of client.beta.deploymentRuns.list({
  deployment_id: deployment.id,
  has_error: true,
})) {
  console.log(run.created_at, run.error?.type, run.error?.message);
}
```

Your teammate calls `GET /v1/deployment_runs?deployment_id=...&has_error=true` and must send the `managed-agents-2026-04-01` beta header on the raw request. Each failed run's `error.type` explains why session creation was rejected.